Generating types from a single sample payload gave a developer at a bicycle parts wholesaler a required field with no members. His approval service for Claude requests would reject any call where that field went missing or gained a key.

The field is `metadata` in the prompt frame of Inference hooks, which only Claude Enterprise organizations can use. It is a reserved extension map of string keys to string values, and it is sent empty today, as `"metadata": {}`. An AI security server, the HTTPS service that returns allow or deny verdicts, should require nothing from it. The field may be absent, it may be present, and any keys may appear in it.

The type should be an optional, open map. In Python, this read tolerates all three cases:

```python
metadata = body.get("metadata", {})
```